**Deciding whether `plugin.json` is definitive for a Claude Code plugin's components**

A Claude Code plugin's components, such as commands, agents, skills, and hooks, can be declared both in its own `plugin.json` and in its entry in the marketplace's `marketplace.json`. One boolean on the entry settles whether `plugin.json` is the definitive source for them. That boolean is `strict`, and an entry that omits it gets `true`. Its value makes no difference to which file is the manifest when a plugin ships without `plugin.json`: the entry serves as the manifest either way. Written out, the default is:

```json
"strict": true
```